Charm Industrial's chemistry lab uses Claude to design experiments and analyze results faster, according to Anthropic's case study on the carbon removal company. The lab generates thousands of experimental data points that need rapid analysis, which is one of the ways data complexity compounds across Charm's operations. The case study lists this use under accelerated research and development.